**Q: I'm building a pair-programming tool on Claude Fable 5.1. What wording gets it to keep the human in the loop?**

Add a short system prompt line that tells Claude Fable 5.1 when you want user-facing text and what each update should hold. For example:

```text
Before you start, say in a line what you're about to do; brief updates while you work help the user follow along. Close with a short recap that stands on its own — what you found, what you did, and what's next — so a reader who only sees the last message has the full picture.
```

Before adding it, confirm that your client receives progress updates and remove any prompt lines that suppress narration.